**Q: Some `user.tool_confirmation` events in my session listing have `session_thread_id` and some don't. I never set it. Bug?**

That's expected behavior. In Managed Agents sessions (beta, Claude API), the server sets `session_thread_id` on `user.tool_confirmation` and `user.custom_tool_result` events to record where it routed them. When the field has a value, it names the subagent thread that received the confirmation or result. When the event was routed to the primary thread, the server omits the field.

Don't carry this reading over to `user.interrupt`, where the same field name chooses what gets interrupted: a missing `session_thread_id` there means every non-archived thread in a multiagent session.